**How sandbox code could bypass approvals and budget**

Tool settings, approvals and the budget of an agent on Claude Managed Agents (beta) do not cover requests that sandbox code sends straight to the Claude API. Such requests could start sessions, delete them, or run web search and web fetch, up to whatever the credential permits. An environment with `limited` networking blocks them unless `api.anthropic.com` is reachable through its `allowed_hosts` list. Vault storage does not prevent this use, which is why an agent should never hold a Claude API key or access token.